`user.interrupt` requeues the work of a Claude Managed Agents (beta) session whose self-hosted worker could not mount a memory store. In that failure, the worker logs the problem and fails the work item, while the session stays `idle` with a `requires_action` stop reason and emits no error event. Fix the cause on the host first, then send the event. The next worker that claims the work retries the mount.